**Styling and truncating strings in a Claude Code mod**

A string in a mod's element tree can be colored with a theme key or a value like `'red'`, set `bold`, `italic`, or `dimColor`, and wrapped or cut through `wrap`, which takes values such as `'wrap'`, `'truncate'`, `'truncate-start'`, `'truncate-middle'`, `'truncate-end'`, and `'clip'`. Mind the versions: `'clip'` and `maxLines` need Claude Code v2.1.326, while `size`, `weight`, `mono`, and `tabular` need v2.1.299 and keep the tree from drawing on older releases. All of these are props of `Text`, available on every surface.

```javascript
Text({ color: 'red', wrap: 'truncate-end', children: ['Count: 0'] })
```